Samuel, a consultant who helps nonprofits set up their software tools, has studied the example configurations for Claude Code in the anthropics/claude-code GitHub repository. A client asks for a control that none of the examples shows, and he needs the full list of what an administrator can set.

Complete documentation on all available Claude Code managed settings is at https://code.claude.com/docs/en/settings. The README in the repository's `examples/settings` folder sends readers to that address under its "Full Documentation" heading.

The example files, such as `settings-lax.json` and `settings-strict.json`, are only starting points, and the README describes them as community-maintained snippets that may be unsupported or incorrect. To learn whether the control his client wants exists as a managed setting, Samuel should look it up on the documentation page before adding anything to the client's settings file.